Tomás is spending an afternoon with Claude reworking an old front-end codebase that sets `innerHTML` in many places. He has the Security Guidance plugin installed, and on the first such edit it alerted him to the risk of XSS, or cross-site scripting. Later in the same session Claude wrote similar code and the same alert did not come back. He wonders whether the plugin has stopped working.

The behaviour matches how the plugin's marketplace listing describes it. Warnings from Security Guidance are session-scoped, so a user sees each one only once per session. Tomás already saw the `innerHTML` warning, and it is not repeated for the rest of that session. The limit applies to each warning separately, so a different one that he has not yet seen, such as a warning about `eval()`, can still appear.